**I'm subscribing to raw video with the Zoom Meeting SDK on Windows and it keeps failing. I figured I subscribe first and start raw recording afterwards. Is that the right order?**

No, the order is the reverse. The Zoom plugin's Windows Meeting SDK reference, in anthropics/knowledge-work-plugins, gives two causes for a failed video subscription: the app is not in a meeting, or it has no recording permission. Its fix has four steps:

1. Confirm the meeting status is `MEETING_STATUS_INMEETING`.
2. Start raw recording first with `StartRawRecording()`.
3. Check recording permission with `CanStartRecording()`.
4. Subscribe only after recording has started.

Subscribing before the recording starts goes against the fourth step, so move the subscription later in your flow.